**Four features missing from Claude Models on Google Cloud (Anthropic managed)**

Linked billing (beta) isn't available on Claude Models on Google Cloud (Anthropic managed), the Anthropic-run Claude API reached through a Google Cloud project. The same holds for workload authorization grants (beta) and for MCP tunnels. Signing in with Claude (beta) is unsupported too, though there is an alternative for it: create the app in an organization on the first-party Claude API.